A 400 validation error on a follow-up turn after a Claude web search can come from edited conversation history. When a Messages API conversation includes results from the web search tool, the next request has to return the assistant's content blocks unchanged. Code that rebuilds those blocks and drops or alters a result's encrypted data makes the request fail, since the API decrypts that data to put the results back into Claude's context. The field to preserve on each `web_search_result` is `encrypted_content`.